Jonas knows that a partner company hosts several MCP servers, but all he has is the company's domain name. In the MCP Inspector web client (version 2.21.0 and later), that is enough, provided the domain publishes an AI Catalog, a file listing Server Cards, the JSON documents that describe remote MCP servers. He opens **Add Servers → Import from Server Card…** and types the bare domain. For `example.com`, the Inspector looks up `https://example.com/.well-known/ai-catalog.json`.

Later he builds a catalog for his own team and wants to try it on his laptop before deploying. Any URL ending in `/.well-known/ai-catalog.json` is read as a catalog too, so he enters the full local address in the same field:

```text
http://localhost:3000/.well-known/ai-catalog.json
```

Either way, he then picks one server from the catalog.